**Worked example: marking up a contract with `/pdf-viewer:annotate`**

Suppose a user of the PDF Viewer plugin, from Anthropic's anthropics/knowledge-work-plugins repository, runs `/pdf-viewer:annotate` on a contract and gives no specific markup instructions. The command's default workflow then directs Claude as follows.

If the contract is not yet showing in the viewer, Claude is to open it with `display_pdf`. If it is already open, the existing `viewUUID` is reused.

Having read the content, Claude is to describe its planned annotations before making them. The command gives this sample proposal:

> "I'll highlight the termination clause on page 2, add a note 'Review 30-day window' next to it, and stamp page 1 as DRAFT. Sound good?"

DRAFT is only one possible stamp. A stamp can bear any label, with APPROVED, CONFIDENTIAL and REVIEWED among the other examples listed. Images can be placed too, namely signatures, initials or logos, and for those the command refers to `/pdf-viewer:sign`.

When the user approves the proposal, Claude is to call the `interact` tool with batched commands: `add_annotations` to place the markup, plus `get_screenshot` of the affected page. Claude then shows that screenshot and asks whether the user wants edits. Next it moves to the following section of the contract and goes through the cycle again. At the end, the command has Claude remind the user that the annotated PDF can be downloaded from the viewer toolbar.